On Claude Enterprise plans that draw members from a finite seat pool, `POST /v1/organizations/invites` picks the seat itself. This Admin API endpoint takes no tier parameter: it uses the lowest tier that still has availability. It also never purchases a seat. If every seat is taken, the request fails with a 400 error, and the fix is to add seats through the organization's plan management and then retry.